**Q: When resuming a Claude Managed Agents session in C#, it seems logical to fetch the history, work out what I missed, and subscribe afterwards. Right?**

Reverse it. The new stream comes first, then the status, then the history:

```csharp
var events = client.Beta.Sessions.Events;
using var stream = await events.WithRawResponse.StreamStreaming(session.ID);
var status = (await client.Beta.Sessions.Retrieve(session.ID)).Status;
var history = (await events.List(session.ID)).Paginate();
```

A stream carries only events that come after it was opened, so anything arriving between an earlier history read and a later subscription would show up in neither. Going through `WithRawResponse` matters too, because plain `StreamStreaming` makes no connection until you begin reading it. Since the history and the stream can overlap, skip event IDs you have already handled when you read the stream. Do not resend the user message.